Who can change what an agent is told to do? In the Claude Managed Agents beta, when a session mounts a GitHub repository, the answer includes everyone able to get a commit into it: a contributor, the author of a merged external pull request, or a compromised dependency. Any of these can introduce or alter a skill under `.claude/skills`, and the next session loads it as instructions with no review in between. For that reason, treat the repository as lying inside the agent's trust boundary and mount trusted ones only.